Sofia, a data scientist, chats privately with Claude in Slack for hours each week using her linked Claude account. Her manager studies the company's breakdown of Claude spending by type of work and wonders why none of that heavy use seems to register.

It is left out on purpose. The Claude Tag analytics page at `claude.ai/analytics/claude-tag` splits channel spend into Engaged, Proactive, Scheduled and Monitoring, and that split doesn't include one-to-one DMs from members who have connected a Claude account. Those DMs bill to the sender's own seat, under the seat's usual limits, and not to the organization's usage balance. The billing differs for a member who hasn't connected a Claude account, whose one-to-one DM can bill to the organization's usage balance.